A meeting-notes summarizer on the Claude API opens its prompt with a five-step "think before writing" routine inherited from an older setup. The team has cleaned the rest of the opener but keeps postponing a decision on this routine, fearing a large experiment.

The experiment needed is small. A two-cell ablation compares just two configurations on the eval:

- Cell 1: the cleaned opener alone.
- Cell 2: the cleaned opener plus the suspect block.

Everything else stays frozen, so any difference can be attributed to the block. If cost or the quality gate (the score threshold the app must hold) shifts beyond the noise seen in repeat runs of an unchanged config, the block is load-bearing. If the cells tie, it is dead weight at the scale the test can detect. A tie is relative to the metric used, so secondary diagnostics deserve a look too.